**Sent connector: can Claude tell whether a message actually arrived?**

Yes. With the Sent connector, which links Claude to Sent's SMS, WhatsApp and RCS messaging, Claude can view a message's content, the channel it used, its status and its delivery events. The five delivery events are queued, sent, delivered, read and failed. Three tools in the connector carry the `messages` prefix: `messages.send`, `messages.get` and `messages.activities.list`. A single request can therefore ask Claude to send a message and then check whether it was delivered.